The finance director who used to approve unusual contract terms at a publishing company has left. The company's commercial counsel set up his contract tooling months ago through a full interview, and now he needs to update one contact without going through all of it again.

The customize component of the Commercial Legal plugin for Claude handles this case. It offers guided customization of the commercial contracts practice profile, which is the team profile written by the plugin's cold-start interview. Its purpose is to let a user change one thing without re-running that whole interview.

The items it can adjust include risk posture, escalation contacts and playbook positions. The counsel would use customize to change the escalation contact. He could return to it later if the team shifted its risk posture or revised a playbook position.